The `/call-prep` skill is the example that Anthropic's guide "Deploying Claude across your organization" uses to show movement between Claude Cowork adoption levels. A sales rep takes the call-prep workflow she has been running by hand and turns it into that skill, which carries her from Level 1 to Level 2. The skill is then an asset the rest of the organization can inherit. Once she schedules it to run before every calendar event tagged "external," she is at Level 3.